The tool use system prompt is a special system prompt that the Claude API includes automatically when a request uses `tools`; it enables tool use for the model. Its size in tokens depends on the model and on the `tool_choice` setting. That count excludes tokens from tool definitions and from `tool_use` and `tool_result` blocks. It is added to the normal input and output tokens when the total cost of the request is calculated.